**Who gets the cost when several people talk to Claude Tag in one thread?**

*Say I start a Slack thread with Claude, and then two teammates jump in with their own questions. Does the whole thing land on me in the spend report?*

No. Claude Tag attributes channel spend to at most one Slack user at a time, and work someone asked for goes to the person who asked. The spend for each of Claude's replies goes to the member whose message Claude was responding to. In your thread, replies to your messages count toward you and replies to each teammate count toward that teammate, so the spend is split across the three of you. Claude Enterprise organizations see this by grouping the Analytics API's beta cost endpoint by `claude_tag_user_id`.